# Side by side: the two credential modes of an MCP tunnel

An MCP tunnel on Claude Platform (research preview) depends on a tunnel stack, the software deployed inside your network. You choose one of two ways to get credentials to that stack. Programmatic access, built on Workload Identity Federation, is the recommended mode. The manual mode is fully supported too, and the Helm and Docker Compose deploy guides each cover it in a **Without programmatic access** tab.

| | Programmatic access | Manual |
| --- | --- | --- |
| API tokens | The stack mints short-lived ones from your identity provider | Programmatic access is skipped |
| Tunnel token | Fetched by the stack through the Tunnels API | You reveal it with the eye icon next to **Token** on the detail page and treat it as a secret |
| CA certificate | Generated locally by the stack, which registers only the public certificate with Anthropic | You generate it and register it on the tunnel |
| Server certificate | Generated locally by the stack | You supply it to the stack as a secret, with the token |
| Mode-specific values to collect | Federation rule ID (`fdrl_...`) and organization ID | Tunnel token and the registered CA certificate |

Both columns share two values, each shown on the tunnel's detail page in the Claude Console: the tunnel ID (`tnl_...`) and the tunnel domain. The organization ID is a UUID found at `platform.claude.com/settings/organization`.

Programmatic access leaves some work with you. The private key never leaves your environment, you must secure the private keys, and you must renew the server certificate before it expires.